**Tracing an answer back to a page of a PDF**

Someone reading an answer drawn from a long paper or manual often wants to know which page supports a given statement. A developer building on the Claude API can supply that by sending the PDF as a document with `"citations": {"enabled": True}` in the Python SDK request. The response then includes structured citations that name the pages where the information was found, so an app can direct readers to them. This capability is the citations feature applied to PDF documents, and it is available on all current Claude models, including `claude-sonnet-5-5`.